**One of my custom tools updates a shared in-memory counter with no locking. Is that okay on a self-hosted worker?**

At the default setting, yes. `EnvironmentWorker` in Claude Managed Agents (beta) has `max_concurrent_calls` (TypeScript `maxConcurrentCalls`, Go `MaxConcurrentCalls`) at 1, so a session's tool calls run one at a time.

Raise it above 1, or lift the cap with `None` (TypeScript `null`, Go `-1`), and calls from different session threads run concurrently. Your tools must then be safe to call concurrently, which an unlocked counter is not.

Calls from a single thread still run in sequence, except in a session with async tools. There, only calls to the same built-in tool run one at a time, with `write` and `edit` counted as one tool. Your custom tool falls outside that rule.